**What remains to be done once a Claude moderation prompt ships**

Users whose posts get blocked need to understand the reason, the team needs to see patterns in what is being flagged, and the system's performance needs regular checking and refinement. These needs arise when a moderation solution built on the Claude API moves into production. Anthropic answers them with three named best practices, in this order: "Provide clear feedback to users," "Analyze moderated content," and "Continuously evaluate and improve."